Priya runs a small investing newsletter and wants Claude to work through hundreds of reader questions overnight, some of which need a live share price from her own price service. Her first idea was to describe the lookup function in the prompt and hope for parseable replies.

The beta Create a Message Batch endpoint on Claude Platform (`POST /v1/messages/batches`) handles many Messages requests at once, and each request's `params.tools` array can declare client tools, meaning functions that her own code runs. A definition has a `name`, an optional but strongly recommended `description`, and an `input_schema`, the JSON schema for the tool's input:

```json
[
  {
    "name": "get_stock_price",
    "description": "Get the current stock price for a given ticker symbol.",
    "input_schema": {
      "type": "object",
      "properties": {
        "ticker": {
          "type": "string",
          "description": "The stock ticker symbol, e.g. AAPL for Apple Inc."
        }
      },
      "required": ["ticker"]
    }
  }
]
```

Server tools are a separate type, each with its own behavior.